**Ads and promos of 15 to 60 seconds**

Testimonials, product shots, or footage that a user already has can be made into a promo or ad running 15 to 60 seconds, intended for LinkedIn, Shorts, TikTok, or Reels. Writing comes first, covering the hook and the on-screen text, and cutting the ad follows. The Descript plugin in the Claude marketplace handles this job through `create-social-ad`.